**How do I actually reach a fallback model that my message thread seems to ignore?**

Send the full conversation without `thread`. On the Claude API, server-side fallback inside a message thread (beta) requires the API to rebuild the thread's conversation for the fallback model. Where it can't, it passes over that model and raises no error. Claude Opus 5.5 might be skipped on a Claude Opus 5.6 thread, for example, and Claude Sonnet 5.5 might be skipped on a Claude Sonnet 5.6 thread. If your requested model refuses and the skipping leaves no fallback model to try, that refusal is the response you receive. An unthreaded request is how you fall back to the skipped model.